**`data/tls.ext`, the MCP tunnel server certificate's extension file**

`data/tls.ext` lists the extensions applied when you sign the server certificate in a manual Docker Compose install of MCP tunnels on Claude Platform (research preview). Its first line satisfies a requirement: the Subject Alternative Name (SAN) must include `*.<tunnel-domain>`. The other two lines set the authority key identifier and the `serverAuth` extended key usage. `TUNNEL_DOMAIN` must already hold the tunnel's domain.

```bash
cat > data/tls.ext <<EOF
subjectAltName = DNS:${TUNNEL_DOMAIN},DNS:*.${TUNNEL_DOMAIN}
authorityKeyIdentifier = keyid,issuer
extendedKeyUsage = serverAuth
EOF
```